Users who leave a Claude API conversation for more than an hour come back to an expired prompt cache under both available lifetimes. The returning request re-writes the prefix, and the 1-hour duration charges its higher write price for doing so. Look only at pauses above 5 minutes: when around 60% or more of them also exceed an hour, every Claude model is best served by the 5-minute default cache duration.